**Any way to stop certain content from getting to Claude in the first place, instead of deleting it later? This is for a Claude Enterprise rollout.**

Look at inference hooks. With them, each prompt from Claude chat, Cowork and Claude Code is sent to a server run by your security team, or by their vendor, before Claude responds. That server returns an allow-or-deny decision, so material that should never reach Claude is stopped on the way in. Retention works differently: it only governs how long content stays once it is already there. Inference hooks are a good proposal to raise when you discuss the retention window with your data-governance policy owner. The help center's Inference hooks overview explains who can turn them on.